An on-call engineer, Lena, is sketching how data moves through her team's agent service, which uses the Claude Agent SDK and sends transcripts to an object store. Her first drawing has the agent writing straight to the bucket, so she is puzzled to find transcript files on the container's disk during a run.

The drawing is missing a step. A session store, the `SessionStore` adapter passed as `sessionStore` in TypeScript or `session_store` in Python, works by dual write. The Claude Code subprocess that the SDK runs puts transcript entries on local disk first. After that, the SDK forwards those entries to the adapter's `append()` method. The store is a mirror built from the local writes, so files on disk during a run are expected. Whether the local file remains once the run finishes depends on whether the run started fresh or was resumed from the store.